**`gateway_listen` versus `gateway_proxy_address`: aren't these the same endpoint? Self-hosted Claude Managed Agents, egress gateway.**

They describe two different connections. `egress.gateway_listen` (`CMA_EGRESS__GATEWAY_LISTEN`) is on the server side. It is the address of the server's second listener, which serves the gateway and nothing else. You can omit it and get the default, `:8410`, but be aware that this default listens on every interface.

`egress.gateway_proxy_address` (`CMA_EGRESS__GATEWAY_PROXY_ADDRESS`) is on the gateway side. It is the `host:port` at which sandboxes reach the gateway's proxy port. It has no default and is required. So the gateway connects to the first address, and sandboxes connect to the second. Set either one only together with `egress.gateway_enabled: true`, because otherwise the server doesn't start.